`/skills/pptx/` is where Anthropic's PowerPoint Agent Skill is placed inside the code execution container of a Claude Messages API request. It is one case of the general pattern `/skills/{skill-name}/`, in which the directory carries the Skill's name. For a custom Skill that you uploaded, the name comes from the `name` field of its `SKILL.md` file. The `skill_01...` ID that identifies the custom Skill in API requests is not used for the directory.